A developer estimating Claude API costs often needs to know how many tokens a prompt or a file contains, without having the model generate a response to find out. The Claude API covers this with `count_tokens`, which reports the count and performs no inference. Turning that number into a dollar estimate also requires current per-model rates from Anthropic's Pricing page.